A data analyst named Lena installed a Claude Code plugin from her terminal last week without giving it any settings. The plugin asks for a service URL, and she is about to uninstall it and start over just to supply one.

She can fill in the plugin's `userConfig` values, the options it declares in its manifest, after installation. Inside a Claude Code session, this command opens the configuration dialog:

```text
/plugin configure my-plugin@my-marketplace
```

There is also a route that needs no session. In the shell, `claude plugin configure` shows which options are still unset, and it saves values piped in on stdin, which suits a script. That shell command requires Claude Code v2.1.285 or later, so Lena should check her version before relying on it.